The content block events of a Claude API stream, `content_block_start`, `content_block_delta` and `content_block_stop`, form the middle of a simple text reply sent as Server-Sent Events (SSE). `message_start` comes before them. `message_delta` comes after `content_block_stop`, and `message_stop` ends the stream. Listing only the `event:` lines gives this order:

```
event: message_start
event: content_block_start
event: content_block_delta
event: content_block_stop
event: message_delta
event: message_stop
```

In the real stream a `data:` line follows each of these.